Which bug comes first? A bakery wholesale-ordering agent on Claude Fable 5.2 re-renders its system prompt with a fresh timestamp, and it also trims old tool results late in long orders. The developer leans toward the quicker patch.

Both are edits that break preserved thinking on the Claude API: an edit to already-sent content invalidates every `thinking` block after it. Causes are ranked by reasoning lost, not by ease. Each one is described by its `pattern`, its site in the code, whether the edit is deliberate, and the turns of reasoning it costs. The report lays them out in a table captioned "ranked by reasoning lost":

```
Pattern | Site (file:line) | Traffic class | Deliberate? | Conversations affected | First-break turn | Reasoning lost (turns)
```

The bakery's two causes each get a row, and the one costing more turns of reasoning goes on top.